Luca's review agent sometimes asks for a payment ID that isn't in the database. His Python handler then tries to read fields from an empty lookup, throws an exception, and never sends an answer back.

The Claude Cookbook's MongoDB fraud review agent on Claude Managed Agents treats a missing record as an ordinary result. Two of its custom tool handlers, `get_transaction` and `hybrid_search_similar_frauds`, check the lookup and return an error dict instead of raising:

```python
# get_transaction
if not doc:
    return {"error": "not_found", "transaction_id": transaction_id}

# hybrid_search_similar_frauds
if not txn:
    return {"error": "not_found", "transaction_id": transaction_id, "similar": []}
```

The dict travels back to the agent as JSON like any other tool result and names the ID that failed. The hybrid search version adds `"similar": []`, so its error result carries the same `similar` key that a successful search returns.